Don't state in the Verification Portal, or tell your account team, that your current organization is free of protected health information (PHI) if your company has Legacy Zero Data Retention (ZDR) together with a Business Associate Agreement (BAA) with Anthropic. With both in place, a new organization is where you should use the beta ZDR offering for Claude's most capable models, Enterprise Frontier Safeguards (EFS).